Personal Finance in Claude is a feature that lets a person connect bank and card accounts to Claude and ask about their money in their own words. Anthropic announced on November 5, 2026 that it was available in beta. The changelog entry for the release lists the product as Claude and the account type as Individual, so the beta was announced for individual accounts.